**Q: Suppose a credential for our Cyber Verification Program workspace gets stolen. How fast do we need to be able to kill it?**

Within 24 hours. If you hold Red Team Access or Specialized Access in Anthropic's Cyber Verification Program, you must be able to revoke any compromised credential or identity inside that window. The rule names identities as well as credentials, so being able to invalidate a token alone is not enough.

Revocation is separate from reporting. At all access levels, you must also report suspected breaches or misuse involving the grant to Anthropic within 72 hours, or within 24 hours for a security incident.